**Custom `bwrap` and `socat` builds on Linux**

Ingrid administers a fleet of Linux workstations. Her team compiled its own copies of two helper programs, `bwrap` and `socat`, and put their folder at the front of `PATH` so that Claude Code's sandbox would pick them up. After an update, the custom copies were no longer the ones running.

The cause is a breaking change in Claude Code 2.1.346 (December 11, 2026). On Linux, the sandbox, which restricts the commands Claude runs, was changed to start the system's `bwrap` and `socat` even if others come first on `PATH`. Reordering `PATH` no longer selects them.

To use different copies, Ingrid points to them with two managed settings, which administrators control: `sandbox.bwrapPath` picks the `bwrap` program and `sandbox.socatPath` picks the `socat` program. Machines that are content with the system copies need neither setting.